Claude Mythos 5.2, available only to organizations verified through Anthropic's verification programs, supports fast mode in Messages API requests. On the Claude API its fast mode costs the same as Claude Fable 5.2's: $16 USD per million input tokens and $80 USD per million output tokens. The fast mode setting, `speed: "fast"`, doesn't belong everywhere. Remove it in Claude Managed Agents, and remove it on any platform or hosting option where fast mode isn't listed as available for the model you are moving to.